**My team keeps passing our `.claude` folder around in chat and everyone ends up with a different version. Does Claude Code have something better?**

Yes, plugins exist for this problem. A Claude Code plugin is a single versioned, installable unit that carries a setup from one person to the next. It can bundle skills, subagents, hooks and MCP server configs, along with less common pieces such as language server protocol servers, background monitors and themes. Instead of each teammate copying files between machines and hoping the copies stay in sync, everyone installs the same plugin, which has one version and needs one install.